Hand-written interfaces for "things the agent asked to run" fill a file in a bus-fleet maintenance app, and the developer wants the compiler to check them against the real shapes.

The Anthropic TypeScript SDK exports these types for Claude Managed Agents under `Anthropic.Beta.Sessions`. Three event types represent a tool call, and a union covers them all:

```typescript
type ToolCall =
  | Anthropic.Beta.Sessions.BetaManagedAgentsAgentCustomToolUseEvent // agent.custom_tool_use
  | Anthropic.Beta.Sessions.BetaManagedAgentsAgentToolUseEvent // agent.tool_use
  | Anthropic.Beta.Sessions.BetaManagedAgentsAgentMCPToolUseEvent; // agent.mcp_tool_use
```

Direction decides the other two names. An event that the app sends to a session, such as `user.custom_tool_result`, is typed `BetaManagedAgentsEventParams`. An event that arrives on the session stream is typed `BetaManagedAgentsStreamSessionEvents`. The reference custom tool loop, which needs `@anthropic-ai/sdk` 1.19.0 or later, uses exactly these types and stores pending calls in a `Map<string, ToolCall>` keyed by event ID.